Claude Managed Agents gained support for NVIDIA OpenShell in an entry that Anthropic posted to the Claude changelog on Sep 28, 2026. According to that entry, OpenShell can serve as the runtime for self-hosted sandboxes in Claude Managed Agents, where it controls what an agent can access and what it can do. The capability was announced as a public beta. The changelog entry carries the Beta label and lists API as its account type.